**Which tools in Spara's Claude plugin cover leads, conversations and CRM data?**

Six of the tools that the Spara plugin lists in the Claude Marketplace fall into this group, in three pairs. For leads there are `get_lead` and `list_leads`. Conversations have `get_conversations` and `list_conversations`, and both of those names are plural, unlike the singular `get_lead`. The pair for data fields is `list_crm_fields` and `list_data_model_fields`. Spara is a platform whose AI agents talk to buyers for go-to-market teams, and these six tools are part of the plugin's 21.